A new hire who should be able to use playground and manage API keys is invited to a Claude Console organization with the `developer` role. The credential matters here: by default, the Claude Admin API takes this request only with an `org:admin` access token, so the administrator exports one as `ANTHROPIC_AUTH_TOKEN` and unsets `ANTHROPIC_API_KEY`. The response shows the invite's status and when it expires. In Python, the call is `client.organization.invites.create`.

```python
client = anthropic.Anthropic()

new_invite = client.organization.invites.create(
    email="user@example.com",
    role="developer",
)
print(new_invite.status, new_invite.expires_at)
```